**Worked example: booking a dentist visit with Claude for iOS**

Dana wants to find time for a dentist appointment using the Claude app on her iPhone. The iOS app integration is supported on all Claude plans.

She types conversationally, since Claude understands natural language: "When am I free next week for a dentist appointment?" Answering means reading her calendar, and reading requires permission. Claude asks at that moment, explains why it needs calendar access, and offers three choices: Allow once, Always allow and Don't allow. Dana picks Allow once.

Claude accesses only the data this request needs, which is the event details required to check her availability. Her location is irrelevant to the question, so it isn't used.

Next Dana writes, "Schedule a dentist appointment for next Friday at 10 AM." Naming the day and time follows the general advice for good results: be specific, and include details such as dates, times and locations. Writing an event differs from reading the calendar because it can use the system UI without permission. Dana reviews the details before saving.

Suppose the event doesn't open correctly. Dana has three things to verify:

- A calendar app is installed on the phone.
- Her preferred calendar app is set as the default for calendar events.
- The calendar app she is trying to use is up to date.

If she later asks Claude to modify an event, whether it can be edited depends on her ownership of that event.